**Where does the key live that renews our proxy's certificate? I need it for an asset inventory. Claude Enterprise MCP tunnel, running on Kubernetes.**

It depends on the certificate option you picked. If you installed with a setup token or with the **Your own CA** option, the CA key that renews the server certificate for the stack's proxy (`mcp-proxy`) is held in the Secret named `mcp-tunnel`. List that Secret in your inventory as one that must never be deleted, since renewal relies on the key inside it. Also note that anyone able to read the namespace's Secrets can read the CA key.

With **Your own server certificate**, the deployment has no setup component and no renewal job, so you renew the certificate yourself before it expires.